`LAG` and `LEAD` return the previous and next row's value in the window function patterns of the `sql-queries` skill, part of the data plugin in Anthropic's knowledge-work-plugins repository. Both use an offset of 1 and the same window. The skill writes `FIRST_VALUE` and `LAST_VALUE` with a full frame, one that runs from `UNBOUNDED PRECEDING` to `UNBOUNDED FOLLOWING`.

```sql
LAG(value, 1) OVER (PARTITION BY entity ORDER BY date_col) as prev_value
LEAD(value, 1) OVER (PARTITION BY entity ORDER BY date_col) as next_value

FIRST_VALUE(status) OVER (PARTITION BY user_id ORDER BY created_at ROWS BETWEEN UNBOUNDED PRECEDING AND UNBOUNDED FOLLOWING)
LAST_VALUE(status) OVER (PARTITION BY user_id ORDER BY created_at ROWS BETWEEN UNBOUNDED PRECEDING AND UNBOUNDED FOLLOWING)
```